**`cma-server-admin login` finished fine. Anything left before I start running `ant` against our self-hosted Claude Managed Agents server?**

One more step. Pick a terminal to reserve for this server, and set `ANTHROPIC_BASE_URL` in it to the URL you gave `login`:

```bash
export ANTHROPIC_BASE_URL=https://cma.example.com
```

If you open a new terminal for this work, run the same `export` there as well. The variable matters because without it `ant` can send a request to `api.anthropic.com` instead of your server.

Keep two tools out of the reserved terminal: Claude Code and `docker compose`. Both read `ANTHROPIC_BASE_URL` too, so don't run them in the terminal where you've exported the variable for the self-hosted server.